**Troubleshooting project tag reports in the Usage and Cost Analytics API**

These entries concern the beta reports that group Claude Enterprise usage and cost by claude.ai project and project tag, where a project tag is a key and value label such as `cost_code` and `CC-4410`.

**My key can't report by project tag.** Check which key you are using. The reports need an Analytics API key with the `read:analytics` scope, created by the primary owner once the Analytics API is turned on. A key belonging to a parent organization is unable to report by project tag.

**My organization is on Claude Console.** Project and project tag reports aren't offered there. They are limited to Claude Enterprise. In a Console organization, use the same API to split cost by workspace.

**I'm unsure what to put inside `tags.claude_project[...]`.** Use the tag key, not the display name. Find the name on the tags page under **Organization settings** in claude.ai, then write it in lowercase with underscores replacing spaces. A tag displayed as **Cost code** is requested as `tags.claude_project[cost_code]`.

**I tagged a project yesterday, but last month's usage still has no value.** This is expected. Each piece of usage is credited to the value the project held when it occurred. Adding, editing, or deleting a tag never reassigns earlier usage.

**My totals differ from the spend by project or tag page in claude.ai.** That page, at `claude.ai/admin-settings/usage/projects`, counts tags on chats and sessions in its totals. To get totals of that kind from the API, include chat and session tags in the report.

**My cURL output is missing rows.** cURL fetches a single page per request. Resend the identical request, setting `page` to the `next_page` value you received, and stop when `has_more` is `false`. The SDKs and the `ant` CLI handle this for you.